**Q: Why does the corporate-legal plugin split its setup interview into modules instead of giving everyone one questionnaire?**

The cold-start-interview skill in Anthropic's claude-for-legal repository gives its own reason: "Corporate counsel roles vary more than almost any other in-house function." It illustrates the claim with two contrasting jobs. A solo general counsel (GC) at a 50-person startup runs M&A, manages the cap table and acts as board secretary. A corporate counsel at a Fortune 500 company might own only §16 filings and the disclosure committee process. The interview is therefore designed to find out which areas are live for the user and to build only the relevant practice profile.